**`max_iterations` has no effect until you set it**

`max_iterations` is an opt-in ceiling for the tool runner, the beta SDK helper that executes the tools Claude requests and loops on your behalf. When it is set, reaching it ends the loop. When it is omitted, the runner continues until a message from Claude arrives with no tool use in it. Four SDKs write the name in their own style: C# and PHP use `maxIterations`, Java uses `.maxIterations()`, and Go uses `MaxIterations`.